A scientist who wants a structured way to become AI-fluent in their own work, and who has roughly 3 hours to spend, can find that program on Claude Academy. The material is divided into 40 lessons. No completion badge is awarded at the end, so it does not suit someone whose aim is to collect one. The course is called AI Fluency for Scientists, and it carries a beta label.